Before any artwork is drawn, the user's original request is examined for its subtle conceptual thread. That thread then goes into the art as a niche, sophisticated reference, which is not always a literal one. Claude is given this task as a critical step named "deducing the subtle reference" in the canvas-design skill, one of the skills Anthropic publishes on GitHub in anthropics/skills.